**Where the Ruby tool runner keeps the conversation history**

*I passed my `messages` array to the beta tool runner in Anthropic's Ruby SDK and expected it to grow as tools ran. After the run it still has only my first message. Where did the history go?*

Nothing was lost. The runner copies the `messages` array you create it with, and it also copies one you assign with `runner.params = …`, so your own array stays as it was. The conversation so far, tool calls and tool results included, lives in `runner.params[:messages]`:

```ruby
messages = [{role: "user", content: "What's 15 * 7?"}]

runner = client.beta.messages.tool_runner(
  model: "claude-sonnet-5-6",
  max_tokens: 1024,
  messages: messages,
  tools: [tool]
)

runner.each_message { |message| puts runner.params[:messages].length }
```